**Cleaning up before a setup retry: what not to delete**

Starting from a clean slate can look attractive after setup fails on a Claude Enterprise MCP tunnel, but part of the install should survive the retry. A certificate authority (CA) that the tunnel already has may be stored there, and setup retains it on the next run. Where it can be stored depends on the deployment tool: Docker Compose installs should hold on to `data/`, and Helm or Argo CD installs should hold on to the Secret named `mcp-tunnel`.